**`.mcp.json` in Claude Code**

`.mcp.json` configures Model Context Protocol (MCP) servers for a project in Claude Code. MCP servers give Claude access to external tools such as databases, APIs and browsers. This file is for the project-scoped servers that the whole team uses. A server that you want to keep to yourself doesn't belong in it; personal servers go in `~/.claude.json`.